The example deployment-orchestrator agent in Anthropic's sample `enterprise-devops` plugin shows an agent file referencing the plugin's shared `lib/` code. It builds the path with `${CLAUDE_PLUGIN_ROOT}`, the variable that Claude Code plugins use for portable path references. For monitoring, it loads `DatadogClient` and requests metrics for a service over a time range:

```javascript
const { DatadogClient } = require('${CLAUDE_PLUGIN_ROOT}/lib/integrations/datadog')
const metrics = await DatadogClient.getMetrics(service, timeRange)
```